Before designing a large agent team, check it against the numbers 20, 1 and 25. A coordinator agent may list no more than 20 agents it can delegate to, with `self` (a copy of the coordinator) appearing once at most. Its subagents cannot delegate further, because only one level is allowed. No more than 25 child threads, each the isolated conversation of one subagent, can exist in the session, even if some sit idle. These are the roster, depth and thread limits of multiagent sessions in Claude Managed Agents, a beta feature under the `managed-agents-2026-04-01` header.